Two or three regenerations of the baseline artifact, with no word of the prompt altered, give a hill-climb a threshold that it needs ahead of round 1. The case is a Claude-powered app in which the prompt produces a retrieval index, memory store or synthesized corpus and the eval scores reads against it. Each regenerated build gets identical scoring. Whatever range the scores cover arose with no edit at all, so a later edit must move the score by more than that range. These runs are called no-change rebuilds, and their spread is the noise floor for one edit.